A real estate agent pays for ads that open a WhatsApp chat when someone taps them. Plenty of chats arrive, but many say only "hi" and go nowhere, and she cannot tell which part of her spending produced the serious buyers. She wants both the wording and the tracking looked over before she spends more.

Ads of this kind are called Click-to-WhatsApp ads, and Automations.app's WhatsApp Business Skills plugin, listed in the Claude marketplace, includes a skill for them named `whatsapp-click-to-whatsapp-ads`. As Automations.app describes it, the skill plans and audits the ads, the ad copy, the conversation starters, and attribution from spend to qualified chats. Ad copy and conversation starters cover her wording question, while attribution covers the link between money spent and chats worth pursuing. She gets the skill by adding the plugin to Claude from its marketplace page.